**What the Playground Plugin Produces**

Playground is a plugin listed in the Claude marketplace at claude.com/marketplace/plugins/playground. It generates interactive HTML playgrounds, which its listing defines as self-contained single-file explorers. Each explorer has three parts: visual controls for the user to adjust, a live preview panel that shows the result, and a natural-language prompt output with a one-click copy button.

The term "self-contained" refers to how a playground is packaged. Every one that the plugin generates is a single HTML file. All of its CSS and all of its JavaScript are written inline in that file, so it requires no external dependencies.

A newly generated playground arrives with several things already in place. It ships with a dark theme and sensible defaults for its controls, and it includes 3–5 named presets. The preview panel updates instantly whenever a control is adjusted.

The third part, the prompt output, is written in qualitative, human-readable language rather than as a raw dump of values. According to the listing, this wording makes the prompt ready to paste directly into Claude or into other tools. The copy button attached to the output takes the text in one click.